A genealogy society keeps its family trees in a desktop application, and a volunteer developer has been replaying recorded macros to add new records. The macros break whenever a dialog opens somewhere unexpected.

Computer use on the Claude API fits this job. It lets Claude operate a desktop environment by looking at screenshots and requesting mouse and keyboard actions, so each step can follow what is on screen.

It is a client-side tool, which means the society's own code supplies the desktop and carries out every action. It also requires a sandboxed computing environment. The volunteer should install the application in a dedicated virtual machine or container with minimal privileges instead of using the office PC. With Claude Opus 5.6, the request enables the capability through the computer toolset:

```json
"tools": [{"type": "computer_toolset_20260801"}]
```